**Two settings that stay with the developer**

Many settings that the Enterprise Admin Console can't handle can still be controlled by leaving managed settings on developers' computers. That workaround fails for two Claude Code settings, which belong to the developer whether or not the organization keeps managed settings beside the console. They are the added directories and `claudeMdExcludes`. An administrator who is migrating from `managed-settings.json` to the console should check for them first and expect developers to set them in their own settings from then on.